A hobbyist programmer's setup run gets partway through and then fails with a bad-request error while creating the main agent. The message points at the part that lets one agent hand work to another.

She is provisioning the road trip planner quickstart (anthropics/claude-quickstarts). Its planner agent has a `multiagent` coordinator roster, a list that names the reviewer agent which checks itineraries. When `./agents/setup.sh` returns a 400 naming `multiagent` while creating the planner, her org is not enrolled in the Claude Managed Agents update that ships coordinator rosters.

She can still run the app. Deleting the `multiagent` block in `agents/roadtrip-planner.md` gives a single-agent copy to use until the org is enrolled. She removes the block and runs setup again:

```bash
./agents/setup.sh
```